**I blocked an ad host on `web_fetch`, and it still turns up in my agent's search results. Bug in Claude Managed Agents?**

That behavior is expected. The `web_search` and `web_fetch` entries of the agent toolset have independent domain lists, so a `blocked_domains` list on fetch says nothing about what search may return. To keep the host out of search too, give the `web_search` entry a list of its own.

The two lists don't have to be the same kind. Search can be held to an allowlist while fetch uses a blocklist:

```python
"configs": [
    {"name": "web_search", "allowed_domains": ["arxiv.org"]},
    {"name": "web_fetch", "blocked_domains": ["ads.example.com"]},
]
```

You could also put `ads.example.com` in a `blocked_domains` list on both entries. A single entry takes only one of the two list types.